**Q: I came across something called Runway Dev while browsing the Claude marketplace. What is it?**

Runway Dev is a plugin in the Claude marketplace that helps developers integrate video, image and audio generation into their apps through Runway's API. The models involved come from Runway and from other providers too, so the plugin is not restricted to Runway's own models.

It has two parts. One is an MCP connection to your Runway Dev account, which lets a coding agent inspect and manage resources in your project. The other is a set of skills, which give guidance on using the official SDKs and on integrating Runway features. Accessing project resources requires a Runway Dev account.